Aiko has contributed steadily to the Model Context Protocol (MCP) for three months. Two teammates at her company already belong to the project's GitHub organization and have offered to vouch for her.

That pairing doesn't satisfy the MCP Contributor Ladder. A candidate for Member, the role that brings GitHub organization membership and triage rights, can be sponsored in one of two ways: by two Members or Maintainers from different organizations, or by one Core Maintainer or Lead Maintainer. Aiko's teammates share an organization, so she can keep one of them and find a second Member or Maintainer from elsewhere. Alternatively, a single Core Maintainer or Lead Maintainer is enough.

Approval is by no-objection: existing Members must raise no objection within 7 days of her nomination.